Why a customer-owned storage bucket failed, and which workspaces depend on it, are questions that a Claude Platform organization webhook event (beta) leaves unanswered. What it does tell you is the event type, the organization and the bucket:

```json
"data": {
  "type": "external_storage.failed",
  "id": "estrg_01SDCCSbTxrXDpWc1phhtcfK",
  "organization_id": "org_011CZkZBj9RsYd3wNcHvKq6t"
}
```

The bucket's ID is the `estrg_` value, found in `data.id` for both `external_storage.failed` and `external_storage.recovered`.